Oracle AI Data Platform Workbench Spark Connectors was, according to its listing, live-validated on the workbench `tpcds` cluster running Spark 3.5.0. The listing for this Claude Code plugin reports the outcome across 21 test rows: 17 were marked PASS and the remaining 4 were marked ship-as-is.